Custom skills, the skills you create yourself for specialized workflows in the Claude apps, don't move when you migrate a personal Claude account to a Team or Enterprise organization. Download any that you want to keep before the migration starts. The **Download** command is in the menu at the top of a skill's page, and it produces a copy that you can upload again.